The Claude Code Migration Kit README gives one rule for budgeting a language migration: use a visible multiplication. The formula is units of work × per-unit estimate, and the README says the budget should be "never a vibes number." The advice appears in its note on cost and rate limits, alongside the warning that a production-scale port can consume billions of input tokens inside two weeks.